**We attached a Bundle to our org-wide Slack defaults last month, but the Claude Tag API shows no target for it. Did the attachment get dropped?**

The missing entry doesn't tell you that. In the Claude Tag API, a beta for Claude Enterprise organizations, the targets list of a Claude Tag Bundle (a named set of access such as connectors and repositories) covers attachments to channels and workspaces and nothing more. Slack defaults are the organization-wide values that you set in claude.ai, and they are neither a channel nor a workspace. An attachment to them therefore never appears among the targets.

To confirm that the Bundle is still attached to your Slack defaults, open claude.ai and check there. Include that check in any audit of where access is attached.